`docker compose logs --since 1h mcp-proxy` shows whether the proxy of a Claude Enterprise MCP tunnel on Docker Compose has picked up the certificate from a certificate authority (CA) that setup added. Run it from the deployment directory, and repeat it until `TLS certificate reloaded` appears with a time later than the setup run.

```bash
docker compose logs --since 1h mcp-proxy
```

If 2 minutes pass without that line, create the proxy and tunnel client containers again instead. Research preview tunnels need release 3.0.0 or later for this repair.